**How painful are upgrades of Anthropic's .NET client?**

*I'm new to calling Claude from .NET, and I've been burned by libraries that reshuffle everything each release. Should I expect the same from the `Anthropic` package, or can I keep it current?*

Anthropic's stated position for its C# SDK is that backward compatibility is taken seriously, with the aim that developers can count on a smooth upgrade experience. The package generally follows SemVer (Semantic Versioning) conventions. The exceptions allowed in minor versions are narrow: changes to technically public internals that aren't intended or documented for outside use, and changes not expected to affect the vast majority of users. Plan more carefully for major upgrades, because the Claude API version that your requests use is determined by the SDK's major version.